# Troubleshooting dynamic workflows launched from the Agent SDK

These entries apply to Claude Code dynamic workflows (background JavaScript scripts that spawn subagents) started through the Python Agent SDK, version 0.2.90 or later.

**A failure notification appears mid-run, then the workflow starts again.**
A stage failed, for instance because an agent used up its structured-output retries. Claude typically relaunches the workflow after that. Agents that had finished return their cached results, so most of the repeated work is the failed stage. Nothing is broken, but the run will cost more than a clean one.

**After restarting in a new session, everything ran from the beginning.**
Resumption is tied to the session. A stopped run can be picked up within the session that started it, while a new session begins the workflow fresh.

**`Bash` succeeded although it is missing from `allowed_tools`.**
Check whether the command was read-only. The SDK never shows an interactive permission prompt and follows the permission rules you configure, but non-interactive runs automatically allow read-only commands and deny the rest. Keep setting an explicit `allowed_tools` list.

**The expected `SUMMARY.md` was never written.**
Workflow agents pass findings back as return values so that the script can hold them in variables. In the Claude Cookbook's runs, an agent that tried to create such a report-style file was told to return the content instead. Look for the findings in the run's result. The behavior concerns reports only; code, data files and converted documents still write to disk normally.